**Both artifact publishing and external sharing read false for our org, so no artifact link can work anymore, correct?**

That conclusion goes too far. Each of these flags, returned by the Anthropic Compliance API endpoint `GET /v1/compliance/organizations/{organization_id}/settings`, has an exception.

`artifact_publishing_enabled` (admin setting "Artifacts") tells whether members can create, edit and share artifacts. When it is false, some existing artifacts and links still work.

`artifact_external_sharing_enabled` (admin setting "External sharing") tells whether members can share artifacts by public link. When it is false, an admin can still allow a public link for a single artifact.

Two false values show that members lack those abilities in general, while some older links and individually allowed public links may remain live.